Starting from a template is one way to make a short animation in Claude, as an alternative to asking in a chat. The user opens the **Artifacts** tab, picks one of the Motion templates, and writes a description of the animation they have in mind. That route leads into Claude Motion, the beta animation feature for organizations on Team and Enterprise plans.